**The ID was copied correctly, so why the `400`?**

Compare two organizations: the one whose credential sent the request and the one that created the end customer's user profile. On platforms other than Microsoft Foundry, a difference between them can fail the ID check and return `invalid_request_error` with status `400`. This happens even when your company holds both, such as a Claude API organization alongside a Claude Platform on AWS organization. The remedy sits with your Anthropic account team, who can set up sharing so that one organization's user profiles are usable from the other.